**Test plan: an event handler for budgeted Claude Managed Agents sessions**

The handler under test reads the event stream of a Claude Managed Agents (beta) session that was created with a `budget`, a hard cap on spend at public list rates. It must mark the job "paused at budget" in the right cases.

**Case 1: the ordinary sequence.** Feed one `session.thread_status_idle` event with `stop_reason` `budget_reached` for each thread, then `session.usage`, then `session.status_idle` with `budget_reached`. Expect the handler to record cumulative usage and list cost from the usage event, which always comes immediately before that idle event.

**Case 2: a thread finishes its turn.** Change one thread's `stop_reason` to `end_turn`. This happens when a thread's last request crosses the cap and also completes the turn. Expect "paused at budget" anyway, because the session-level `stop_reason` is the signal to trust.

**Case 3: cost above the cap.** Use a `max_list_cost` of `"50"` (50 cents) and a reported `list_cost` of `"53"`. Expect no billing alert. The request that crossed the cap was admitted while the session was under it and ran to completion.

**Case 4: open workflow runs.** Open two runs, one of them already idle. Supply a `workflow_run.status_idle` event only for the run that was not idle, and expect the handler not to wait for a second one.

**Case 5: async tools.** Feed an idle event with `requires_action`, send the confirmation or tool result, then let the session go `running` with no model request and go idle with `budget_reached`. Expect the handler to keep listening after the first idle event and not to read `running` as proof that budget remains.